A user who already has a deck that needs reorganising, a single slide that needs refining, or only a rough outline is covered by the claims of one Claude marketplace listing. That listing says whole decks can be restructured, slides can be refined individually, and outlines can become presentations that it calls polished and shareable. It is the listing for the Zoho Show plugin.